"I can't read [file]" is a message from a Claude for Legal plugin that most often means the plugin was installed project-scoped, for one project only, and the file sits outside the project folder. Anthropic's QUICKSTART.md offers two fixes: move the file into the project folder, or reinstall the plugin user-scoped so that it is available for all projects. Switching scope takes two commands, with the install run from the home directory:

```
/plugin uninstall <plugin>
/plugin install <plugin>@claude-for-legal
```